Kwame, an identity engineer, is setting up the Microsoft 365 connector for Claude on behalf of a tenant whose Global Administrator doesn't use Claude. He needs both connector apps added to Microsoft Entra ID. Manual setup starts by adding two service principals, the service-level identities for the two M365 MCP for Claude app registrations. Both are required, and he adds them in Microsoft Graph Explorer.

For M365 MCP Client for Claude:

```
POST https://graph.microsoft.com/v1.0/servicePrincipals
{"appId":"08ad6f98-a4f8-4635-bb8d-f1a3044760f0"}
```

For M365 MCP Server for Claude:

```
POST https://graph.microsoft.com/v1.0/servicePrincipals
{"appId":"07c030f6-5743-41b7-ba00-0a6e85f37c17"}
```

The endpoint is identical in both requests, and only the `appId` differs. Adding the principals is the first of the manual steps. Admin consent for each app follows, and on Team and Enterprise plans a Claude organization Owner also enables the connector in Organization settings > Connectors.